A small-cap researcher generates a one-page summary for a thinly followed company and notices that it never says whether the quarter came in above or below what analysts expected. This can be the intended result under the equity research tear sheet in the S&P Global plugin, part of the `anthropics/financial-services` repository.

The skill frames the headline earnings bullet as a beat or miss only when consensus estimate data, the expectations of covering analysts, is available for the reported period. In that case the wording follows this pattern: "Revenue of $X beat/missed consensus of $Y by Z%."

When the tools do not return consensus data for that period, the skill tells Claude to describe results in absolute terms and growth rates only. It states plainly that consensus figures must not be fabricated, so the researcher's page reports revenue and its growth without any comparison to expectations.